**Q: Zoom for Government web SDK via npm: different package name?**

The name stays `@zoom/meetingsdk`, and the version is what changes. For the ZFG-specific npm option of the Zoom Meeting SDK for Web, where ZFG stands for Zoom for Government, you set that dependency to a ZFG version. The Zoom plugin's web reference in Anthropic's knowledge-work-plugins repository shows it as `3.11.2-zfg`:

```json
{
  "dependencies": {
    "@zoom/meetingsdk": "3.11.2-zfg"
  }
}
```

This package is the first of two options for government applications, the second being to configure ZFG endpoints in code. SDK credentials for government applications are applied for at the ZFG Marketplace, marketplace.zoomgov.com.